Every morning a recruiter pastes the same paragraphs of guidance into a new chat before asking for help with job postings. The developer beside him has a related complaint: the functions wired into their agent are rigid, and their descriptions take up space.

Both frustrations appear in Anthropic's comparison of ways to extend an agent. Prompts are conversation-level instructions for one-off tasks. They load in every conversation they're included in and are always in context, so the same guidance gets repeated across conversations. Traditional tools are fixed functions. They are always available, their descriptions sit in context, and the model can't always modify or extend them.

The comparison sets these beside Agent Skills, folders of procedural knowledge and scripts that load on demand and cost about 100 tokens per skill until triggered. The recruiter's recurring guidance could live in such a folder, provided its description is written well enough to trigger it.